A logistics company uses Claude only through a cloud platform, and its staff chat in a claude.ai organization. An engineer wants customers to log in to a shipment tracker with their Claude accounts, but he can't tell where to register the tracker.

The feature he needs is signing in with Claude (beta), which relies on an OAuth app. That app is created in a Claude Console organization, so the claude.ai organization won't do. The Console organization must also be on the first-party Claude API (`api.anthropic.com`). Because this company reaches Claude only through a cloud platform, it has to create a separate organization on the Claude API for the app. Whoever creates the OAuth app needs the Admin role in that organization.